**Do I need to pay for Claude to use the desktop or mobile app?**

No. The Claude apps for desktop and mobile are available on every plan type Anthropic lists: Free, Pro, Max, Ultra, Team, and Enterprise. A Free account is enough to use them. Having the app does not unlock everything in it, however, because some features are only available to paid plans. Chat works on all plans, including Free. Claude Code and Claude Cowork are examples of features that Free does not include, since both are available on Pro, Max, Ultra, Team, and Enterprise.